**Using Claude Opus 5.6 through the Claude API, my `send_email` tool occasionally gets rejected by the mail server. How do I tell Claude the call failed rather than succeeded?**

Return a tool result as usual, but mark it as a failure. On the `tool_result` for that call, set this flag:

```json
"is_error": true
```

Alongside the flag, provide an informative error message, for example one saying that the mail server rejected the recipient address. Given a flagged result, Claude will typically acknowledge the error and then either try a different approach or ask for clarification. That behavior is typical rather than guaranteed. The flag applies whenever the execution of a user-defined tool, meaning a tool your own application runs, fails.